**Zero data retention status of self-hosted sandboxes**

ZDR, short for zero data retention, is not gained by moving a Claude Managed Agents sandbox onto your own machines. The self-hosted sandboxes feature (beta) is listed as not eligible. One exception applies: self-hosted Managed Agents under Legacy ZDR. Managed Agents sessions are stateful resources, and their transcripts persist until you delete them, regardless of whether the tool calls were executed in a sandbox you host.